**Three places a Claude Tag credential can come from**

Priya runs platform engineering at a logistics firm. Her team's Claude Tag sessions, where Claude works on requests from Slack channels, run in a self-hosted environment on runners inside the company network. Claude needs to call a shipment-tracking API and some AWS services, and Priya wants to know where the keys for those calls can live.

In a self-hosted environment, Claude uses the connectors an admin adds only through a self-hosted Agent Proxy, which adds the credential to the request. The proxy can draw it from three sources:

1. **Its secrets file**, whose entries name where the proxy reads each secret.
2. **Its own cloud identity**, on AWS or Google Cloud.
3. **Credentials saved in the organization's settings**, which Anthropic stores.

Priya could put the tracking key in the secrets file and let the proxy sign the AWS requests as its own identity.